The reporting module in Lucía's inventory app was written years ago, and nobody ever added automated checks for it. A suggested security fix touches that module, and she wants to know how much she can rely on it not breaking anything.

The Claude Security plugin for Claude Code flags this case. Every suggested patch is reviewed by agents independent of its author, and that review must vouch that the code's behaviour is otherwise unchanged. When the review marks the patched code as exercised by none of the project's tests, the patch notes that no project test of it was run. Its claim of unchanged behaviour then rests on review rather than on a test run.

Lucía can look for that note before applying the patch, so she knows which kind of evidence stands behind it.